Claude is able to use remote connectors, and one integration depends on that ability to bring nonprofit research into a conversation. Searching charitable organizations by cause, location, or keyword, and reading their profiles, all rest on remote connector support. The integration in question is the Benevity connector, which paid Claude plan users can enable to reach Benevity's nonprofit database.